The Inference hooks audit trail, kept in a Claude Enterprise organization's Activity Feed, omits two things around a circuit breaker trip. First, per-request Inference hooks activities are not written for as long as the breaker stays tripped; the trip activity, `inference_hooks_circuit_breaker_tripped`, is the feed's record of that window. Second, when the breaker recovers automatically after your AI security server answers a background test request with a valid verdict, that recovery is not recorded in any mode.